**We've already done prompt caching, batching and effort tuning, and our Claude API bill is still large and steady every month. Is there anything left that isn't a code change, and who handles it?**

Talk to your Anthropic account team. That is the route for customers whose steady-state Claude API spend is material, meaning a significant ongoing amount. The topic to raise is commercial pricing, the kind that no request parameter sets. Committed-use discounts are one example, and workspace spend limits belong to the same category. The Claude Cookbook guide "Cost Optimization on the Claude API" leaves these out of scope, since it covers levers such as caching, the Batch API and model selection, and refers customers with material spend to the account team for the commercial side.